**Q: We already have routings for a lot of our parts. Does Claude for Manufacturing's rfq-to-quote skill still model every line, or does it use what we have?**

It decides line by line whether step 7, the design step that builds an internal CAD model for estimating, needs to run. There are three cases.

If a routing exists for the current revision, step 7 is skipped and the routing is the basis. A model is built only if the estimator asks for a cross-check, and the line still stops at Gate 3, the estimator's review.

If the only routing is for another revision, it is superseded. The line is treated as having no routing, and the superseded routing is named so nobody prices from it.

If there is no routing at all, step 7 runs.